Back from three weeks of leave, a medical policy manager wants to catch up on any Medicare coverage policies that appeared or changed while she was away. The CMS Coverage MCP connector includes `cms_whats_new` for this purpose. The Healthcare MCP Tool Reference in Anthropic's Prior Authorization Review Skill, kept in the `anthropics/healthcare` GitHub repository, describes it as finding recently updated or newly published coverage determinations.

By default the tool covers the last 30 days, a window that includes her three-week absence. It looks for both revisions to existing determinations and ones published for the first time. Coverage determinations in this connector come in two kinds: National Coverage Determinations, which apply uniformly across all states, and Local Coverage Determinations, which are regional policies by Medicare Administrative Contractors.